**My Claude Code install has worked for ages. Now it complains about the version. Who is asking for a newer one?**

The wording tells you. A model, auto mode or your organization can each require a newer Claude Code version:

- A model: `Claude Code ... does not support this model; version ... or newer is required`
- Auto mode: `Auto mode needs a newer version of Claude Code`
- Your organization: `Claude Code ... or later is required for your organization`
- Your organization's policy: `Claude Code ... is older than the minimum version required by your organization's policy`

All four are request errors. The model message and the first organization message state the version you need, so compare that number with the version you have installed.